**Old EFS keys and buckets: who keeps them running**

An old Enterprise Frontier Safeguards (EFS, beta) key or bucket on Google Cloud remains necessary to Anthropic for the data already stored. Responsibility depends on how it was retired. A platform that replaces its own key or bucket keeps the previous one working until it expires. When a key or bucket is replaced, removed, or turned off through the beta data controls API, which manages customer-held resources on a user profile, whoever holds it must keep it working in Google Cloud.